Within one Claude Code session, a later OpenTelemetry event can show a smaller or duplicated sequence number. The cause is resuming without forking: the `session.id` stays the same while the numbering comes from the resuming process, and each process counts from 0 at its own start. For a reliable order, sort the session's events by `event.timestamp` first and apply `event.sequence` only as the tiebreaker between equal timestamps.